# Troubleshooting: a session is missing from the Claude Code session picker

**Symptom.** You run `claude --resume`, the session picker (the CLI's list of saved conversations) opens, and the session you want isn't there.

**Cause 1: it lives in another directory.** Claude Code stores sessions per project directory. The default list holds sessions from the current worktree, with background sessions included and marked `bg`, plus sessions started elsewhere that added the current directory with `/add-dir`. Press `Ctrl+W` to see all worktrees of the repository, or `Ctrl+A` to see every project on this machine.

**Cause 2: how the session began.** The picker omits sessions created with `claude -p` or the Agent SDK, and sessions whose first prompt was a `/loop` command. `claude --continue` skips all three kinds as well. A `-p` or SDK session still opens by its ID:

```bash
claude --resume <session-id>
```

The non-interactive form `claude -p --continue` does include `-p`, SDK, and `/loop` sessions.

**Cause 3: it was started inside another session.** An interactive session launched inside another one, for example in a terminal window that Claude opened, isn't shown in the picker in terminals you opened yourself, and `claude --continue` passes over it there. Take the ID from the name of its transcript file and run `claude --resume <session-id>`. If the session wasn't saved, it can't be resumed.

To make your next such session visible in the picker, set this when you start it:

```bash
CLAUDE_CODE_FORCE_SESSION_PERSISTENCE=1 claude
```

Sessions in a tmux server that Claude started need no such step, since they already appear in the picker.